**`rds-global-bundle.pem` in the Claude apps gateway AWS image**

`rds-global-bundle.pem` is the Amazon RDS certificate authority (CA) bundle that gets baked into the Claude apps gateway image in the AWS example of anthropics/claude-code. It serves as the trust anchor for `sslmode=verify-full` in the database connection string. AWS rotates the bundle, so it should be downloaded when absent and not committed. From the `terraform` directory, the download is:

```bash
curl -fL --proto '=https' -o ../rds-global-bundle.pem \
  https://truststore.pki.rds.amazonaws.com/global/global-bundle.pem
```